When a nonconformance report (NCR) holds no measurements, or is marked `is_subjective: true`, a qualitative impression must not stand in for a drift analysis. The correct handling is to leave the check out and state the reason, since the analysis needs measured values. Anthropic gives Claude this instruction for the statistical process control (SPC) drift check, one of the pattern checks in the root-cause-capa skill of its Claude for Manufacturing plugin.